Two hours of back-and-forth with Claude have produced a correct BigQuery analysis for a car-rental booking site. The developer is about to paste the whole transcript into a notes file so that she can reuse it next quarter.

An Agent Skill on Claude Platform is the better home for it: instructions in a `SKILL.md` file that other Claude instances read when the Skill is relevant. The instance that she just worked with, known in this process as Claude A, can write it. Her request can point to the finished task and list what the Skill should hold:

```text
Create a Skill that captures this BigQuery analysis pattern we just used. Include the table schemas, naming conventions, and the rule about filtering test accounts.
```

Claude models handle the Skill format natively, so the reply is properly structured `SKILL.md` content. She then reviews it for conciseness and tests it with a fresh instance.